Ingrid designs board games and wants to share a playtest report in a Reddit community, then add a rules video to the right collection on her YouTube channel. She cannot remember which category labels the community offers.

The Postiz plugin for Claude Code includes platform-specific settings discovery, a way to look up options that belong to one particular network. Reddit flairs and YouTube playlists are the two examples that its claude.com marketplace listing gives, and they are the settings Ingrid needs.

Once the `POSTIZ_API_KEY` environment variable is set, she can ask:

```
What Reddit flairs are available for my connected subreddit?
```

The question concerns a connected subreddit, and the prompt "List all my connected social media integrations" shows what she has linked. Postiz is a social media automation plugin by Nevo David that also schedules posts and uploads media across 28+ platforms.